A developer who calls `client.beta.agents.*` or `client.beta.sessions.*` from an Anthropic SDK can leave beta headers out of the code and still send valid requests. The reason is that the SDK attaches the required beta header on its own for calls to Claude Managed Agents, the feature that runs an agent loop on Anthropic's orchestration layer with a container per session. Headers are needed in the first place because Managed Agents has beta status.